# Worked example: a Claude Code deep link in an incident runbook

The team behind a service called `web-gateway` wants its on-call engineer to begin investigating with a single click. A Claude Code deep link, a `claude-cli://` URL that opens Claude Code in a new terminal window, can supply both the repository and a prepared prompt.

**Encode the prompt.** The prompt travels inside the URL as the `q` parameter, so it has to be URL-encoded. Run the text through `encodeURIComponent` in a browser console, or use any other URL encoder. Spaces come out as `%20` and commas as `%2C`.

**Write the step.** The link is ordinary Markdown with a `claude-cli://open` target:

```markdown
## High 5xx rate on web-gateway

1. Acknowledge the page in PagerDuty.
2. [Open Claude Code in the gateway repo](claude-cli://open?repo=acme/web-gateway&q=5xx%20rate%20is%20elevated%20on%20web-gateway.%20Check%20recent%20deploys%2C%20error%20logs%20from%20the%20last%2030%20minutes%2C%20and%20open%20incidents%20in%20Linear.)
3. Post initial findings in #incident.
```

For another service, swap `acme/web-gateway` for that service's repository slug, its GitHub `owner/name`.

**Prepare the engineers' machines.** Step 2 works for an engineer only when two things are already true: the `claude-cli://` handler is registered on their machine, and they have run `claude` in their local clone or worktree.

**Check where the runbook is displayed.** Whatever renders the page must permit custom URL schemes. GitHub-rendered Markdown does not permit `claude-cli://`, so in a GitHub README, issue or wiki, step 2 shows the words "Open Claude Code in the gateway repo" with nothing to click. On GitHub, place the URL in a code block, where readers can see it and paste it into the browser's address bar.